**Q: My target URL matches my connector's scheme, host, and port exactly, yet Claude refuses it with `credentials: "include"`. I thought a match was enough?**

A match is required, but it isn't always enough. In file transfers for Claude connectors (the experimental `io.modelcontextprotocol/files` extension), `"include"` tells Claude to send or get the file with the `Authorization` header from the tool call. Claude refuses `include` targets in these cases:

* Claude calls your MCP server without an `Authorization` header
* Your Connectors Directory listing says that the connector handles personal health data
* Some other connectors, too

Set the target's `credentials` to `"omit"` in these cases, and make the URL carry its own authorization, such as a short-lived signature that works for one file.